**Q: I've managed accounts for years and I'm careful about edits. My understanding is that Claude's QuickBooks plugin could change my books without checking with me, depending on how it's set up. Correct?**

Yes, that is correct. With the Intuit QuickBooks plugin in Claude, you control when Claude asks before making changes in QuickBooks, and some settings let Claude make changes without asking. A confirmation before every edit is therefore not guaranteed, because it depends on the settings you have chosen. If you want Claude to check with you before it changes anything in QuickBooks, review those settings and avoid the ones that allow changes without asking.